A farm-advice app's agent starts scripts to pull soil and rainfall data, then says nothing for a while. On another run it speaks again instantly. The developer wants to know which behavior is normal.

Both are, in Claude Managed Agents with async tools (beta, header `managed-agents-2026-04-01`), where tool calls come from scripts. After a response that only starts scripts or uses no tool, the agent waits. It resumes when a script gives output, a script ends, or a message arrives, and it can resume when a call becomes an MCP Task. The message may be yours or come from inside the session: a subagent's reply, a follow-up from the primary thread, or the notice that a workflow run ended.

There is no wait when a script fails to start or when a response that starts scripts is cut off. Check for those cases on the instant run.